# Interview walkthrough: explain this Python handler for the Claude SDK

A candidate is shown this code, where `stream_reply` is an application function that streams from the Claude API, and the other helpers are also the application's own.

```python
import anthropic
import httpx2

try:
    stream_reply(prompt)
except anthropic.EnforcedSpendLimitReachedError:
    pause_queue()
except anthropic.RateLimitError:
    slow_down()
except anthropic.APIStatusError as e:
    if e.status_code == 402:
        notify_billing()
except anthropic.APITimeoutError:
    record("timeout")
except anthropic.APIConnectionError:
    record("no response")
except httpx2.TransportError:
    record("stream interrupted")
```

*Why is the spend-limit class on top?* Every API error code has a class of its own, and `RateLimitError` also catches `EnforcedSpendLimitReachedError` as a subclass. Reversing the two would make the first branch unreachable.

*What lands in `APIStatusError`?* It receives any error response, and also an error event sent inside a stream. Since 402 has no class, the code compares `status_code`. To treat all 5xx responses separately, add `InternalServerError` above it.

*Why two connection branches?* `APITimeoutError` is the client timeout, where the SDK stopped waiting. `APIConnectionError` covers every connection failure before a response arrives, timeouts included, so the narrower one comes first.

*Could `APIError` replace all of it?* It could replace every branch but the last. `APIError` catches status errors, stream error events, timeouts, and pre-response connection failures. A connection that drops or stalls once streaming has begun raises `httpx2.TransportError`, which belongs to `httpx2`, the SDK's HTTP library, and `APIError` lets it pass.